**How do I look up a plugin marketplace validation I ran last week?**

You can't retrieve it through the API. Validate Plugin Marketplace Repository (`POST /v1/organizations/plugin_marketplaces/validate_repository`, in the Plugins API for Claude Enterprise organizations) returns a `PluginMarketplaceValidationReport`. That object is a report handed back in the response and is not a stored object, so nothing in it can be fetched afterwards. The Compliance API won't help either, because the validation records nothing on its activity feed. If you want a history of results, save each response body yourself when the call returns, or run the validation again to get a fresh report.